On a laptop that she hadn't used in a while, a freelance developer tried to test her Claude Code plugin before sending it to a client. The `claude plugin eval` command, which runs a plugin against a suite of test cases and scores the results, printed "plugin eval is currently in early access" instead. She began looking for a sign-up form.

The message concerns her installed version: that Claude Code build predates general availability of the command. The fix is to upgrade:

```bash
claude update
```

After the update, she runs `claude plugin eval` again in a fresh session. Plugin evals need Claude Code v2.1.269 or later, and `claude --version` shows which version is installed.

The similar message "plugin eval is currently unavailable" has a different cause. It means that Anthropic has switched the command off server-side.